A biostatistician is asked to check the numbers behind a draft protocol that a colleague produced with Claude. He needs to know where the calculation results live and where the text that uses them was written.

The colleague ran Step 4 (Clinical Protocol Operations and Statistics) of the clinical-trial-protocol skill from Anthropic's anthropics/healthcare repository. That step creates two new files. `waypoints/04_protocol_operations.md` holds Sections 8-11 of the protocol, and `waypoints/02_sample_size_calculation.json` holds the sample size calculation results. He should read the JSON file for the raw results and the Markdown file for the protocol text.

Step 4 also updates two existing files. In `waypoints/02_protocol_metadata.json`, step 4 is marked complete and a `waypoint_files` object tracking the section files is added. `waypoints/intervention_metadata.json` is likewise updated to mark step 4 complete.